The contributor role applies to shared artifacts in Claude, such as a tracker that Claude built from a chat. A contributor can enter information and check off tasks, but cannot make changes to the tracker itself. Since people added to the artifact start as commenters by default, the user who shares it makes a teammate a contributor to grant this access.